Mei designs interfaces at a small game studio and wonders whether anyone has extended Claude Code so that it acts differently or shows something of its own on screen. She would like examples to study before trying it herself.

The place to look is `claude-code/mods/` in anthropics/claude-code-playground, a GitHub repository maintained by Anthropic's DevRel team. That folder holds mods, which the directory's README defines as "plugins that change what Claude Code does or draw their own UI". The definition covers two cases: a mod may alter Claude Code's behavior, or it may draw a user interface of its own. Both halves of Mei's question fall under it.

Like the other entries under `claude-code/`, the mods are shared as-is and are not recommendations, and they may break as Claude Code changes.